**Q: Is there anything in Anthropic's plugin repos that shows how to pull Zoom recordings into my own system automatically?**

Yes. The Zoom plugin in Anthropic's `knowledge-work-plugins` GitHub repository, under `partner-built/zoom-plugin`, has an example for this. It is a Claude plugin for planning, building, and debugging Zoom integrations, and its `rest-api` skill contains an example titled "Recording Pipeline (Webhook -> Download -> Store)", at `skills/rest-api/examples/recording-pipeline.md`. The stated goal of that example is to "automatically ingest cloud recordings after meetings end." It is a short outline of four high-level steps, running from a webhook subscription through to storage, followed by three common pitfalls to avoid when building the pipeline.